A project coordinator has to confirm that the modeling step of a trial forecast handed over everything it was supposed to. He needs a checklist. For the Clinical Trial Forecast skill in the anthropics/life-sciences repository, the checklist is in the simulation brief, the prompt that directs the agent building the simulation. It requires five deliverables, all in the same directory as the parameter sheet `params.json`:

- `simulate.py`, the simulation program
- `results.json`, the output file of the run
- `figures/*.png`, the figures
- `sim_report.md`, the simulation chapter of the report
- `run_log.txt`, the record of what was run

If he also wants to check what is inside `results.json`, the brief sends him elsewhere. The required keys are given in the separate sim_build instructions.